**The citation system in Claude's web search tool**

The citation system of Claude's built-in web search tool (`web_search_20250305`) shows the evidence behind Claude's responses. When an application renders the citations, users can verify the sources Claude drew on and understand how it arrived at its conclusions. The Claude Academy course "Claude with Google Cloud's Vertex AI" describes the result as a transparent experience that helps build trust. The citations appear in the response as `CitationsWebSearchResultLocation`.